Working on several repositories within one session was a capability that Anthropic intended Claude to gain before the Claude Code GitHub Action reached `v1.0`. The action's roadmap, written during its beta, listed this intention as "Cross-repo support". The roadmap noted that its items are not necessarily in priority order, so the entry's second position in the "Path to 1.0" list does not necessarily indicate its priority.